**I remember the Oracle AI Data Platform Workbench Spark Connectors plugin having exactly 18 skills. Is that the number?**

That is one of two numbers its Claude plugin marketplace listing gives. The longer description of this Claude Code plugin says 18 connector skills. The short summary on the same listing says 26 connector skills, covering Oracle, OCI, SaaS, JDBC, object storage, streaming, REST, Excel and multi-cloud data sources, and it adds that these include dedicated DB2 and Azure SQL guidance. The listing doesn't explain the difference, so when quoting a count, say whether it is the summary's 26 or the longer description's 18.